After Claude Code finished an unattended refactor of a game's save system, Wen asked in the same session, "Is this correct?" The answer defended each choice, and she wasn't convinced that the review had been critical. She wonders why starting over somewhere else would help.

The session that built the code is its author, and an author can rationalize problems away. A fresh Claude Code session or sub-agent makes a useful reviewer because it has no memory of how the code was built and no stake in the approach. It catches the things that the original run talked itself past.

Wen should open a fresh session or sub-agent and have it review the changed code. It is the same kind of sub-agent code review that she would run before a pull request.